**Branch protection rules and rulesets for cloud scheduled tasks**

GitHub branch protection rules and rulesets control which branches a Claude Code cloud scheduled task run (formerly a routine, in research preview) can push to. GitHub evaluates them against the GitHub access you connected, both for runs on Anthropic-managed infrastructure and for self-hosted runs that push through Anthropic's git proxy. A rule that your connected access can bypass therefore does not block the run's push. A self-hosted run that pushes with git credentials provided by your deployment is checked against those credentials instead.